Claude Code has two upkeep steps worth knowing for Claude in Amazon Bedrock, the Messages API on the `bedrock-mantle` endpoint. The first is to stay on the newest release, which `claude update` installs. The second is optional help with model changes: Claude Code can migrate a project's code to a newer model when given a prompt like this one:

```text
/claude-api migrate this project to the latest Claude Opus model
```